# Decision guide: Bash sandbox or whole-process isolation for Claude Code

Start by asking what has to sit inside the boundary.

**Only the commands Claude runs.** The sandboxed Bash tool, which ships with Claude Code, fits this need. Using operating system primitives, it restricts file and network access for Bash, PowerShell, and Monitor tool commands. Check your platform first, because it does not work on native Windows. There you need WSL2, a container, or a VM.

**Commands plus everything else in the session.** The per-command sandbox leaves gaps. Read, Edit, WebFetch, and similar built-in tools run inside the Claude Code process, spawn no arbitrary code, and answer to path or domain permission rules. MCP servers, command hooks, and plugin monitors are their own processes and run unconstrained on the host. When you want built-in tools, MCP servers, and hooks behind a single OS boundary, move the entire Claude Code process into one of these:

- the sandbox runtime
- the dev container, a Docker container managed by VS Code or a compatible editor
- a custom container of your own

**Whole-process isolation without Docker.** Of those three, the sandbox runtime is the one that needs no Docker. It is the npm package `@anthropic-ai/sandbox-runtime`, and it applies the isolation technology behind the built-in Bash sandbox, Seatbelt or bubblewrap, to a whole process instead of to single commands. A Claude Code session started through it has its tools, hooks, and MCP servers constrained along with its shell commands.

Weigh its maturity before you standardize on it. The sandbox runtime is a beta research preview, and its configuration format may change as the package evolves.